One session in a Swift app can talk to Claude while another uses Apple's on-device model, because the choice is made by passing the wanted model when each session is created. Calls to `respond(to:)`, streamed output, guided generation and tool calling work the same way for either model. The shared API is `LanguageModelSession` from Apple's Foundation Models framework, and Claude joins it through Claude for Foundation Models, a package that is still in beta.